**When an agent keeps rewriting the same code in an Agent Skill**

During iteration on an Agent Skill, reading execution traces side by side across test cases can reveal a pattern: the agent works out the same logic from scratch every run, perhaps to build a chart, parse a particular format or validate its output. That repetition tells the creator to write the logic a single time, test it, and ship it with the skill. The place to bundle it is the skill's `scripts/` directory.